**Q: My understanding is that an MCP OAuth token stored in a Claude Managed Agents vault never enters the agent's container. Is that right, and how does the platform know which server gets it?**

That's right. An `mcp_oauth` vault credential is keyed by `mcp_server_url`. When a session's agent declares an `mcp_servers` entry with exactly that URL, Anthropic attaches the token to the connection outside the sandbox. The container never holds it, so a prompt injection has no token to read.

The match is literal: the agent's `mcp_servers[].url` and the credential's `auth.mcp_server_url` must be the same character for character. In the Sentry triage quickstart in Anthropic's claude-quickstarts repository, both are `https://mcp.sentry.dev/mcp`.